# Before and after: fixing the routing in a browser use loop

A team runs `claude-opus-5-6` with the browser use tool (`browser_toolset_20260801`) through the Python SDK, and has just declared a custom tool called `navigate` for moving between screens of its own product. The browser toolset has a member tool (one of its built-in operations) with the same name. The functions named `run_...` below are the team's own.

**Before**

```python
block = next(b for b in response.content if b.type == "tool_use")
if block.name == "navigate":
    run_in_browser(block)
```

Two defects hide here. `next(...)` takes a single call, although one turn can contain any number of them. The test on `block.name` also cannot tell the custom `navigate` from the browser's, so either would be sent to the browser.

**After**

```python
for block in response.content:
    if block.type != "tool_use":
        continue
    if block.toolset_name == "browser":
        run_browser_member(block.name, block.input)
    else:
        run_other_tool(block)
```

The loop now visits every `tool_use` block, and the decision rests on `toolset_name` together with `name`: the first selects the browser path, and the second selects the member within it. Blocks from outside the toolset reach their own handlers.

This fragment shows routing only; collecting a result for every call and stopping browser actions after a failure remain to be added. The surrounding sampling loop needs no special design. It is the standard agent loop, with the browser toolset listed in `tools` next to the custom tool.